Approve Connector Request, in the beta Connectors API for Claude Enterprise organizations, enables a directory connector exactly as an owner would by enabling it in claude.ai with no options. The connector takes the name and URL of its directory listing, has no managed sign-in, and receives no RBAC Role assignment. Members whose role grants all connectors can use it at once.